An estimate for a construction punch-list tool lists two login handlers: one for site managers who browse the Connectors Directory, and another for those who accept a suggestion in a chat. The lead engineer assumes that each entry point talks to the authorization server differently.

The second handler can be struck out. With signing in with Claude, a person adding a connector sees a dialog box offering **Continue with Claude**, and Claude then sends a request to the connector's authorization server asking for access to that person's account. This request is identical from every place that displays the dialog box, so a single implementation serves them all. The handler looks at whether `idp_hint=claude` is present and needs no branch for where the person started. The feature is in beta, and its parameters and behavior can change.